**Expiry, fallback and truncation lead to one error**

Three different situations leave an agent holding a response `id` that can't be continued in a Claude API message thread (beta). The thread may have expired, since the server keeps conversations only for a short time. A fallback model may have produced the last reply. Or the API may have returned the reply without storing it, which happens, for instance, when `max_tokens` cuts off a tool call at the end of the response. Passing such an `id` as `previous_message_id` yields a 404 error in each case, with `error.details.error_code` set to `thread_not_found`.